Say a Claude model on Microsoft Foundry is offered both Hosted on Azure and Hosted on Anthropic, and you want inference on Anthropic infrastructure. Accepting the defaults in the new Foundry portal would give you Azure hosting, so take the longer path. On the model card, select **Deploy** followed by **Custom settings**, then expand **Model version settings**. The versions listed there are labeled by hosting option, and the dropdown in which you choose one is **Model version**.